Where does the output limit go? The developer of a knitting-pattern generator wants to give Claude enough room for a sweater pattern graded across many sizes, and is looking along the streaming call chain for a spot to put the number.

In the Claude API Rust SDK's streaming pattern, the limit belongs to the request params. Call `max_tokens` on the params, rebind the result to the same name, and pass those params to `create_stream`:

```rust
let params = params.max_tokens(64000);
let mut stream = client.messages().create_stream(params).accumulate().await?;
```

After the first line, `params` refers to the request carrying a `max_tokens` of 64000, and the second line opens the stream with it. A value this large calls for streaming: above 21,333, `create()` fails before sending when the default timeout is used. The `accumulate()` call lets the stream also build the final message.